Is an Anthropic OpenTelemetry destination currently receiving deliveries? Terraform can report the answer but will not alter it. The answer is expressed through a pair of nested attributes named `enabled` and `disabled`, both read-only. They sit under the `state` attribute of `anthropic_beta_telemetry_destination`, the data source in Anthropic's public-beta Terraform provider that reads a destination by its `tdst_...` ID.